**Read-only attributes of `anthropic_beta_rbac_group_member`**

In the Anthropic Terraform provider (public beta), the `anthropic_beta_rbac_group_member` resource describes a User's membership in an RBAC (role-based access control) Group and exposes three read-only attributes, all of type String:

- `created_at` is an RFC 3339 timestamp of when the User was added to the RBAC Group.
- `email` is the email of the User.
- `id` is the ID of the User.